Items directly beneath a Confluence page can be whiteboards, databases or folders as well as pages, and listing all of them needs an endpoint that returns any type of child. Anthropic's confluence-api skill (claude-tag-plugins) names the one to use and marks the older, pages-only call as deprecated:

```
GET /api/v2/pages/{id}/direct-children   # direct children of any type
GET /api/v2/pages/{id}/children          # deprecated, child pages only
```